# How to Build and Test a Single Messages API Request for Support Replies

These steps find out whether one request to Claude is enough to answer your product's support tickets. A single request means one Messages API request on Claude Platform and one answer back.

1. **Define a good result in writing.** Do this before you decide how much to build, because the definition is what you test the simplest option against. A good reply might be one that answers the customer's question, follows your refund policy, and needs only light edits before it goes out.

2. **Assemble the request.** Include the ticket. Add the help articles that your code looks up for that ticket, plus a few past replies you liked, as examples for Claude to follow. For many features, a request equipped like this is usually enough.

3. **Run it on real inputs.** Use real tickets from last month.

4. **Grade every reply** against the definition from step 1. A test with real inputs and a way to grade what comes back is called an eval.

5. **Read the misses.** Look at which kinds of tickets the failing replies were answering.

6. **Act on the result.** If the replies match your definition, ship the single request and stop. If some miss, improve the instructions, the articles and the examples before you consider anything larger.

The next size up is a workflow, meaning several requests sent in an order your code sets. The eval is the test that tells you when to move up to it, once improvements to the single request still leave it short of your definition.